To print the destination of its Claude traffic, a Java maintenance-log assistant for an elevator company pieces an address together from its own configuration values. The service uses `FoundryBackend`, and some installations configure a base URL while others supply only a resource, so the home-made helper needs a branch for each.

The Claude API Java SDK release for API version `2026-10-21` provides this answer in a single call:

```java
System.out.println(backend.baseUrl());
```

On `FoundryBackend`, `baseUrl()` returns the URL that requests are sent to. It is the base URL you set, or else the URL built from the resource, and it ends in `/anthropic`. The helper's branches can go, and there is no reason to append that suffix to the result.

The older `getBaseUrl()` is removed from `FoundryBackend` in this release. To read the resource itself, call `resource()`, which replaced `getResource()` and returns an `Optional<String>`.